Per-user activity results for a Claude Enterprise organization are delivered by the Claude API in pages, using cursor-based pagination. A client calling `GET /v1/organizations/analytics/users` (List User Activity, which needs the `read:analytics` scope) reads the user rows from the `data` array, then checks whether anything is left to fetch. A string means another page exists and serves as the opaque cursor for it; null means the last page has been reached. That string-or-null value is the `next_page` field.